# Security Briefing: Zoom Cobrowse for Customer Support

**Subject.** The customer support co-browsing guide in the partner-built Zoom plugin (`anthropics/knowledge-work-plugins`) lists three security considerations for teams that let agents view customers' browsers through the Zoom Cobrowse SDK.

**Who may join.** An agent's credentials should be verified before the app generates a cobrowse token. The guide's example rejects two cases with the same error, an agent who is not in the database and an agent whose record lacks `cobrowseEnabled`:

```javascript
async function validateAgent(agentId) {
  const agent = await database.agents.findOne({ id: agentId });
  
  if (!agent || !agent.cobrowseEnabled) {
    throw new Error("Agent not authorized for cobrowse");
  }
  
  return agent;
}
```

When both checks pass, the function returns the agent record.

**What data is kept.** Under the heading of privacy compliance, the guide presents example settings for GDPR/CCPA-compliant data handling. Its `privacySettings` object has three parts. The `piiMask` entry uses `maskType: "custom_input"` and `maskCssSelectors: ".pii-mask"` to hide fields carrying that class from the agent. The line `sessionRecording: false` means that sessions are not recorded, and `dataRetention: "24h"` auto-deletes session logs.

**How far a session extends.** Four session limits are listed:

- A customer session admits at most 5 agents.
- Tokens expire after 2 hours.
- A session ends automatically after 10 minutes of inactivity.
- Every connection requires HTTPS.

The 2-hour figure matches the guide's authentication server, which computes a token's expiry from its issue time, `iat`, with `const exp = iat + 60 * 60 * 2;`.